Server-side context management, which includes the Claude API's beta context editing feature (header `context-management-2025-06-27`), never invalidates thinking blocks on models with preserved thinking. That guarantee covers edits the API makes before the prompt reaches Claude. It does not extend to client-side edits, meaning changes that the application itself makes to the history: altering an earlier turn that way can invalidate the thinking blocks in every assistant turn that follows it.